**Q:** Copywriter here. For the Claude billing button I've drafted a few label variants to choose from. The sign-in button has several approved wordings, so how many does billing get?

**A:** One. The Linked billing button in Claude Platform OAuth (beta) reads **Link your Claude organization**, so you can set the variants aside. The choice you remember applies only to the sign-in button, which has six permitted phrases: "Sign in with Claude", "Sign up with Claude", "Continue with Claude", "Log in with Claude", "Link your Claude account" and "Link your Claude identity". Watch the last two, since they start with the same words as the billing phrase but belong to sign-in. The two buttons otherwise share a design.